**Is it true the Zoom plugin's JWT check for the Windows Meeting SDK only looks at the token's shape?**

Yes. The `ValidateJWT(const std::wstring& jwt_token)` example in the Zoom plugin's Windows Meeting SDK guide makes three format checks on the JWT (JSON Web Token). It returns false when the token has fewer than 100 characters, when its first three characters are not `eyJ`, or when it does not contain exactly two dots, which separate the token's three parts.

```cpp
bool ValidateJWT(const std::wstring& jwt_token) {
    if (jwt_token.length() < 100) return false;
    if (jwt_token.substr(0, 3) != L"eyJ") return false;
    int dotCount = 0;
    for (wchar_t c : jwt_token) {
        if (c == L'.') dotCount++;
    }
    return dotCount == 2;
}
```

The code above is shortened; the guide's version also writes an error message to `std::cerr` for each failed check.